# Rollout Briefing for the Enablement Team: Claude Desktop on 3P

This briefing is for people preparing training and tooling as an organization moves from Claude Enterprise to Claude Desktop on 3P, in which the desktop app uses a third-party provider for inference.

**Capture screenshots from the right layout.** Chat and Cowork now appear as one experience called Unified Claude, and guides and training sessions should show that layout. It is the default in current versions of Claude Desktop, including where Cowork was previously turned off. An admin who disables Unified Claude disables Chat and Cowork together, while Code carries on unaffected. One exception has an end date: where earlier settings leave Code as the only part turned on, the newest versions keep that arrangement until December 17, 2026.

**Publish skills and plugins from one place.** Distribution happens through the app's configuration. A plugin marketplace is the recommended route: host it in git or over HTTPS, then point `allowedPluginMarketplaces` at it. The Enterprise Admin Console can hold this setting too. Rolling out a newer version takes a change to one configuration value, with no need to send files to each device.

**Treat Claude Code CLI users as a separate job.** Server-managed settings stop applying once the CLI runs on a cloud provider. The policy has to be delivered another way, and there are three:

- a file
- a macOS profile
- the Windows registry